April 20, 2026 was the scheduled retirement date in a deprecation notice that Anthropic published on February 19, 2026. Developers affected by it were advised to migrate to Claude Haiku 4.5. To tell whether a Claude API integration was covered, check for the model ID `claude-3-haiku-20240307`, which is the identifier of the deprecated model, Claude Haiku 3.